A team working in Java or Ruby that wants memory stores in its self-hosted Claude Managed Agents sessions has to run the worker in another language. Those two SDKs cannot mount stores, and the same holds for C#, PHP, Rust and the `ant` CLI worker. Claude Platform on AWS and Claude Models on Google Cloud (Anthropic managed) do not offer the feature at all. Elsewhere, the worker to deploy is `EnvironmentWorker` from the Go, Python or TypeScript SDK.